An interactive fiction game built on Claude's Messages API has a helper function that strips a caching marker off an old message and attaches it to the newest one each turn. It breaks whenever the message format changes.

Automatic prompt caching replaces that helper. With `"cache_control": {"type": "ephemeral"}` at the top level of each request, the breakpoint (the end of the cached prefix) moves to the last cacheable block by itself, so there are no markers to maintain.

Suppose the first request contains the system prompt, User(1), Asst(1) and User(2). All of it is written to the cache. The second request reads System through User(2) from the cache and writes just Asst(2) and User(3). The third reads through User(3) and writes Asst(3) and User(4).

This is available on every platform other than Amazon Bedrock (`bedrock-runtime`), where the top-level field produces a 400 error.